**I believe the docx skill has Claude write JavaScript, not Python, when building a brand-new Word document. Do I have that right?**

Yes. For a new Word document created from scratch, the docx skill in Anthropic's guide "How to create Skills" (November 19, 2025) tells Claude to use docx-js, which creates Word documents using JavaScript/TypeScript. The workflow has three steps. First, Claude must read the skill's entire `docx-js.md` file (~500 lines), a step marked mandatory and carrying the warning "NEVER set any range limits when reading this file." Next, it writes a JavaScript/TypeScript file using the Document, Paragraph and TextRun components. Finally, it exports the result as .docx with `Packer.toBuffer()`. Python is used instead when editing an existing document.